Enterprise Frontier Safeguards (EFS) onboarding for Google Cloud's Agent Platform runs through people at Anthropic. The customer's Anthropic account team provides access to the beta and hands over the setup guide, while a customer without an account team contacts the Anthropic sales team at https://claude.com/contact-sales. If data retention or data sharing is on for any Claude model in the customer's projects, the customer has to tell them that first.